# Decision guide: what to raise with an accountant after a quarterly estimate

The quarterly estimate example in tax-season-organizer, a skill in Anthropic's Small Business plugin, produces a 2025 summary for a made-up sole proprietor and labels it "Not tax advice". Several parts of the federal side are handed to an accountant. The questions below show where.

**Is the bracket right?** The example reaches federal income tax in two moves. It subtracts the deductible half of self-employment tax from annualized net profit, giving adjusted net income, and multiplies that result by an assumed bracket. In its figures, USD 142,000 less USD 10,032 is USD 131,968, and 22% of that is USD 29,033. The 22% is flagged for an accountant's confirmation, since household income bears on the bracket and the effective rate may turn out different.

**Does the QBI deduction change the result?** The qualified business income (QBI) deduction, up to 20%, is not applied anywhere in the calculation. The example's assumptions note that it could reduce federal tax significantly, so it belongs on the list for review.

**How much must be paid to avoid an underpayment penalty?** The example's safe harbor note answers by reference to the prior year, using AGI (adjusted gross income):

- If 2024 AGI was above USD 150,000, total 2025 payments should be at least 110% of 2024 tax.
- Otherwise, total 2025 payments should be at least 100% of 2024 tax.

The note supplies no dollar amount and ends with the instruction, "Ask your accountant for that figure."